**Q: I follow my Claude Code session through Remote Control, and my subagents only ever show a status. That's normal for background ones, right?**

Right. Background subagents, which are the default kind in Claude Code, still show status only on Remote Control clients. What Claude Code 2.1.251 added applies to foreground subagents: their tool calls and the results of those calls stream live to Remote Control clients.

In practice, what you see remotely depends on how the subagent runs. A foreground subagent lets you watch each tool call and result as it happens, while a background subagent reports its status. Because background is the default, status-only is the view you get unless the subagent runs in the foreground.